Getting an entire document into a shared AI memory, and retrieving it later, has its own rules in the Dazzer plugin on the Claude plugin marketplace. Writing that was read is passed along with its description, a file or folder can be sent over the web, and a stored document is read back in quoted form. These cases belong to the skill named handing-over-documents, one of seven that hold Dazzer's rules for using its memory.